A florist's ordering assistant starts its worker from a webhook handler written in Python. The developer wants quicker sharing of seasonal stock notes and a trial run of note removal, and wonders where such settings go in a handler.

In self-hosted sandboxes on Claude Managed Agents (beta), two `EnvironmentWorker` options govern memory stores: `memory_sync_interval`, the shortest time between syncs, and `memory_sync_deletions`, whether local deletions reach the store. They are set wherever the worker is constructed, and a webhook handler counts.

```python
worker = EnvironmentWorker(
    client,
    environment_id=environment_id,
    environment_key=environment_key,
    workdir="/workspace",
    memory_sync_interval=10,
    memory_sync_deletions="log_only",
)
```

Here `client` is an `AsyncAnthropic` client, and `/workspace` must already exist. The TypeScript and Go SDKs offer the same options under their own names. The `ant` CLI worker always uses the defaults, which are 15 seconds and `"enabled"`.